**Q: Reviewing the Zoom plugin's Linux bot sample before I adapt it. How does the join loop pace its retries, and what makes it give up?**

`joinMeetingWithRetry`, in the Linux Meeting SDK bot example of the partner-built Zoom plugin (`anthropics/knowledge-work-plugins`), loops at most `join_retry_attempts` times. When `Join()` returns a retriable error, or the owner (the user whose OBF "on behalf of" token the bot uses) isn't in the meeting, it sleeps for `join_retry_interval_ms` before the next try. That wait is constant and does not grow between attempts. The function returns false on a non-retriable error or once attempts run out, and true when the join is confirmed. The pause looks like this:

```cpp
this_thread::sleep_for(
    chrono::milliseconds(config.join_retry_interval_ms)
);
continue;
```